**Resuming on a thread without resending the conversation**

Because a message thread stores the complete blocks of a turn, picking up a paused turn there takes an empty `messages` array, no `system` and no `tools`. Point `previous_message_id` at the most recent paused response and supply the token in `resumption`:

```json
{
  "model": "claude-opus-5-6",
  "max_tokens": 32768,
  "messages": [],
  "thread": {"type": "continue", "previous_message_id": "msg_..."},
  "resumption": {"type": "enabled", "token": "..."}
}
```

This is the continue request used with Resumable Messages, a Claude API beta. Send `resumption-2026-10-08` and `message-threads-2026-08-12` as beta headers on it and on all other requests in the thread.